A channel's own connections in Claude Tag give everyone in that Slack channel the same capability. Because Claude Tag works through its own accounts, the shared work doesn't change based on who asked for it. Personal connectors are a separate addition: a member's own connectors can also serve that member's own task, provided the member approves.